While revising a short story in the Claude app, Amara asks for feedback on a scene set during an election. She wants comments on her prose, with no lookups of real campaign news mixed in. She has web search switched on, the feature that lets supported models such as Sonnet 5 search the internet, and she still needs it for research later in the chat. Amara can handle this in her message: a user can instruct Claude in the prompt not to use web search. She writes, "Don't use web search for this. Just critique the pacing of the scene below." Another option is clicking the "+" button in the lower left corner of the chat window and clicking "Web search" again to disable it, although the new Claude experience has no such toggle.